**The sanity checks in Task 3 of initiating-coverage**

Task 3 (Valuation Analysis) of the initiating-coverage skill in anthropics/financial-services tells Claude to always perform seven validation checks on a valuation. In order, they are:

1. Historical Multiple Check
2. Peer Comparison
3. Implied Growth Check
4. Market Cap Reasonableness
5. Terminal Value Check
6. WACC Reasonableness
7. Implied Returns Check

WACC is the weighted average cost of capital. Performing the sanity checks is also one of the task's success criteria.